# Briefing: Integration Checks in the ip-legal Plugin

**What the plugin can use.** The ip-legal plugin in Anthropic's claude-for-legal repository can work with five kinds of integration: IP management systems (Anaqua, CPA Global, PatSnap, Clarivate), patent research (Solve Intelligence), legal research (CourtListener, Descrybe), document storage (Google Drive, SharePoint, Box) and Slack. A user does not need all of them, and core features work with file access alone.

**What gets checked.** During onboarding, the cold-start-interview skill tells Claude: "Check what's actually connected, not what's configured." A connector listed in `.mcp.json` counts as *available*, while one that is actually responding counts as *connected*. The skill warns that confusing the two destroys trust.

**How results are reported.** Each integration gets one line in this form:

```
✓ [Integration] — connected (tested)
⚪ [Integration] — configured but not verified. Open your MCP settings to confirm.
✗ [Integration] — not found. [Feature] will fall back to [manual alternative]. [How to connect.]
```

A ✓ requires a successful response to a test, such as calling a simple MCP tool (one the connector exposes) like a list or search. Configuration alone never earns it. The ⚪ mark covers connectors that cannot be probed, and the ✗ mark names both the manual fallback and the way to connect.

**What happens when a connector is missing.** According to the skill, features without their connector fall back to manual alternatives instead of failing silently. A user who sets up an integration after onboarding re-checks the connectors with:

```
/ip-legal:cold-start-interview --check-integrations
```